**Checks Claude Code runs on `--json-schema` before compiling**

The `--json-schema` flag, used with Claude Code in non-interactive mode, has its value checked twice before schema compilation begins. One check rejects a value that can't be parsed as JSON. The other rejects valid JSON that isn't an object. Each has its own message, shown here in that order:

```text
Error: --json-schema is not valid JSON
Error: --json-schema must be a JSON object
```

These differ from `--json-schema is not a valid JSON Schema`, which reports a compilation failure.